**Message Batches API: handling of thinking blocks after history edits**

The Message Batches API treats the history-editing check differently from an ordinary request. That check flags `thinking` blocks produced before the system prompt, tool list or an earlier message changed, on models such as Claude Fable 5.2 and Claude Opus 5.6. When a batch item leaves `prefix_mismatch_behavior` unset, the flagged blocks are dropped, or on some models can be let through, and the item is not failed for it. Only an item carrying this setting (beta `thinking-binding-controls-2026-08-01`) ends as `errored` from the check:

```
thinking.block_binding.prefix_mismatch_behavior: "error"
```